**The `stakeholders` list**

`stakeholders` is the input list for the parallelization example in the Claude Cookbook "Basic workflows" notebook (December 19, 2024, sample Python, not production code). It holds four multi-line strings, each a group name followed by three bulleted concerns, and is passed to `parallel()`, the notebook's function for processing inputs concurrently with one prompt.

```python
stakeholders = [
    """Customers:
    - Price sensitive
    - Want better tech
    - Environmental concerns""",
    """Employees:
    - Job security worries
    - Need new skills
    - Want clear direction""",
    """Investors:
    - Expect growth
    - Want cost control
    - Risk concerns""",
    """Suppliers:
    - Capacity constraints
    - Price pressures
    - Tech transitions""",
]
```